**Can I work out average tokens per request from Anthropic's reporting? Last I checked, the usage report had no call counts.**

That was true of the legacy Usage and Cost API, but the beta Usage and Cost Analytics API adds `requests` on both its usage and cost endpoints, plus `total_tokens` on usage rows. It also includes code execution, which the legacy usage report left out. Those rows have `model: null`, so handle them separately when averaging by model. On the cost endpoint, `requests` is `null` on every row when you group by `cost_type` or `token_type`. With the Python SDK:

```python
import anthropic

client = anthropic.Anthropic()

rows = client.beta.organization.analytics.usage.list(
    starting_at="2026-09-01T00:00:00Z",
    ending_at="2026-10-01T00:00:00Z",
    group_by=["model"],
)

for row in rows:
    print(row.group.model, row.usage.total_tokens, row.usage.requests)
```